The Claude Console (`platform.claude.com`), accessed through the AWS Console, is the console for Claude Platform on AWS. That offering bills through AWS Marketplace, and Anthropic manages its rate limits and quotas. Claude in Amazon Bedrock differs on each point: it uses the Bedrock Console, is billed by AWS as a native service, and has rate limits and quotas managed by AWS. On Bedrock, AWS is also the inference data processor.